**Usage consumed by the routine fire endpoint**

The Claude Code routine fire endpoint starts sessions that draw down Claude Code subscription usage, the same usage that interactive sessions consume. The endpoint is an experimental API for triggering a routine, a saved configuration on Claude Code on the web, over HTTP. Its billing is Claude Code subscription usage on claude.ai and not Claude Platform usage. Calling it requires a claude.ai account on a Pro, Max, Ultra, Team, or Enterprise plan with Claude Code on the web enabled.